**Got my Claude API key. Where do I put it? Do I have to paste it into my code?**

There's no need to put it in code. Store the key in the `ANTHROPIC_API_KEY` environment variable:

```bash
export ANTHROPIC_API_KEY="sk-ant-..."
```

Replace `sk-ant-...` with your actual key. The Anthropic SDK and the `ant` command-line tool both read that variable on their own, so requests made through either one can authenticate without you passing the key explicitly.

Keep the scope in mind: this `export` covers only the shell session where you ran it. A new shell needs the variable set again, unless you configure it to be set for every new shell.